**A 400, 429, 529, 500, or written decline from the Claude API**

Status 429 (rate limit), 529 (overload), and 500 (server error) from the Claude API leave a request unanswered without another model being tried. The same holds for a 400 caused by input or copyright validation. A fourth case looks like success: a 200 whose ordinary text has Claude declining in its own words. Fallback, the retry of a refused request on a different model, responds to none of them. It is reserved for safety classifier declines, which carry `stop_reason: "refusal"`.